An access token for a Model Context Protocol (MCP) server may still work after an administrator has removed the employee's access, because previously issued tokens stay usable until they expire or are revoked. What ends is the supply of new grants: no MCP client gets another Identity Assertion JWT Authorization Grant (ID-JAG), the token traded for an access token, from the identity provider for that employee. This is how centralized revocation behaves in MCP's Enterprise-Managed Authorization extension.